**Planning note: reach, size, and time for an MCP tool call in self-hosted Claude Managed Agents**

Before agents on a self-hosted Claude Managed Agents server use an MCP server with bulky or slow tools, check three sets of settings.

**Reach.** Out of the box, the server connects to no MCP server. Add the exact hostname to `mcp.allowed_hostnames` (`CMA_MCP__ALLOWED_HOSTNAMES`). A host that resolves to a private address needs a second listing in `mcp.private_hostnames`, a setting that exists only in the settings file and draws its entries from the allowed list.

**Size.** `mcp.max_result_bytes` (`CMA_MCP__MAX_RESULT_BYTES`) caps the bytes of a single tool result that a session keeps, and the server discards whatever lies beyond the cap. The default is `8388608` and the smallest accepted value is `1024`. A separate ceiling stands whatever you set: a response over 8 MiB is refused.

| Response size | `mcp.max_result_bytes` | Outcome |
| --- | --- | --- |
| 3 MiB | `8388608` | Kept whole |
| 3 MiB | `1048576` | 1 MiB kept, the rest dropped |
| 10 MiB | `16777216` | Refused |

**Time.** If agent identity is on, the server issues signed agent tokens, and their lifetime is tied to the MCP call timeout. `agent_identity.token_lifetime` measures from `iat` to `exp` and defaults to `5m`. It can't be shorter than `limits.mcp_call_timeout` plus `1m` or longer than `15m`. With a call timeout of three minutes, for example, the valid range runs from `4m` to `15m`, and a longer timeout raises the lower bound. A token that the server has already sent remains valid until its own `exp`.